An older key in a linked Claude Console organization with Enterprise Frontier Safeguards may reach every organization under the parent, if it predates the Compliance API turning on for that organization alone. The Compliance API rejects it with a 400 `invalid_request_error`:

```text
The Compliance API is on for this organization and off for its parent organization, and this key is not restricted to this organization. Create a new key restricted to this organization.
```

A new Console Admin API key made there is limited to that organization; resend with it. In `error.details.error_code`, this case is `api_key_not_restricted_to_organization`.